A team whose Claude reporting tool has outgrown the groupings and filters of the legacy Usage and Cost API can move that integration to a newer API that reports usage and cost along more dimensions. The same API is the choice for anyone starting fresh, and Claude Enterprise organizations, which can't call the legacy endpoints, use it with an Analytics API key. Its name is the Usage and Cost Analytics API, and it is in beta.